The morning after a company training session on 3 March 2026, a learning coordinator asks a developer one narrow question: which skills did staff use in Claude on the day of the workshop itself?

Get Skill Usage, a Claude API endpoint for Claude Enterprise organizations that needs an API key with the `read:analytics` scope, answers single-day questions through its optional `date` query parameter:

```
GET /v1/organizations/analytics/skills?date=2026-03-03
```

The value is written as YYYY-MM-DD and names a UTC day, so the developer should check how the workshop's local hours map onto UTC. The earliest accepted day is 2026-01-01. A request picks either one day with `date` or a range beginning at `starting_date`, never both together. Data typically lags by a day, and asking for a day that is too recent returns an error naming the latest available one.